The budget on a scheduled deployment in Claude Managed Agents is copied onto every session that the deployment fires, so each of those sessions starts with that spend cap. Its update rules differ from those of a session budget. A session budget can be set only at creation and can never return after removal, while the deployment's budget can be cleared and later re-added. Budget amounts are in cents, with `"500"` meaning $5.